**Q: I put `cache_control` inside a member's `configs` value and `defer_loading` at the top of my `computer_toolset_20260801` entry. The Claude API rejects it. What's wrong?**

Both properties are at the wrong level. On the client toolsets `computer_toolset_20260801` and `browser_toolset_20260801`, where one `tools` entry declares a fixed set of member tools, `cache_control` belongs on the entry itself:

```json
{
  "type": "computer_toolset_20260801",
  "cache_control": { "type": "ephemeral" }
}
```

`defer_loading` goes the other way: set it on each member inside `configs`, never on the entry, and give every enabled member the same value. A member's value accepts only `enabled` and `defer_loading`.

Choose one of the two for a given toolset. If its members defer, leave `cache_control` off the entry and set the breakpoint on a non-deferred tool.